Students on Kenji's tutoring site often fire off several questions in a row, and his interface guesses from timing which question a streaming reply belongs to. The guess is sometimes wrong.

The TypeScript Agent SDK offers a better signal on `SDKPartialAssistantMessage`, the `type: "stream_event"` message emitted when `includePartialMessages` is true. Claude Code can set `user_message_uuid` (a string) and `user_message_uuids` (an array of strings) on a turn's first non-ping stream event. It can set them again when the message that the turn is answering changes. Both fields are optional and depend on conditions, so Kenji should remember the latest values he receives instead of expecting them on every event.

Restarts have a marker as well. When a turn continues one that a restart interrupted, the stream events that carry those two fields also carry `resume_reason`, an optional string.